**Q: A tool my agent runs under WSL2 has to create user namespaces. Does the TypeScript Agent SDK sandbox have a setting for that?**

It does. The `allowNestedUserNamespaces` field of `SandboxSettings`, passed as the `sandbox` option of `query()` in the TypeScript Agent SDK, lets sandboxed commands on Linux and WSL2 create user namespaces. It defaults to `false` and requires Claude Code v2.1.305 or later. The SDK version tracks its bundled Claude Code version by patch number, so you need Agent SDK v0.3.305 or later.

```typescript
options: {
  sandbox: {
    enabled: true,
    allowNestedUserNamespaces: true
  }
}
```

Turning it on loosens Bash sandboxing. Before you set it to `true`, read the Claude Code docs for `sandbox.allowNestedUserNamespaces`, which cover the tools that need it.